`/legal-builder-hub:cold-start-interview`, the setup interview of the legal-builder-hub plugin in anthropics/claude-for-legal, can be run again in three ways:

```
/legal-builder-hub:cold-start-interview --redo
/legal-builder-hub:cold-start-interview --redo <section>
/legal-builder-hub:cold-start-interview --check-integrations
```

The first form runs a full re-interview. The second re-interviews only one part of the practice profile. The third re-checks what is connected.